`managed-settings.json` is the file that the Claude Code ROI guide says to create when rolling out Claude Code telemetry across an organization. Once written, the file is deployed through the organization's MDM solution or a configuration management tool. According to the guide, users then can't disable telemetry, and this ensures consistent data collection.